Nearly every buyer of a SQL query assistant for data teams already has a Claude organization and pays Anthropic for API usage. The vendor pads its subscription price to cover Claude costs, and buyers complain that they would rather see that usage on the Anthropic account they already manage.

Linked billing, a beta feature on the Claude API, was built for this audience. It lets customers pay for the Claude usage inside a product through their own Claude organization, and it fits best when most users are Claude Platform customers with such an organization.

One condition falls on the vendor: its own organization must pay Anthropic directly, through prepaid credits or invoiced billing. If it does, the vendor registers an OAuth app for the assistant, each customer links once, and the vendor then picks the payer on every request.